Brian Impact Foundation, a nonprofit that awards fellowships to individual innovators, relied on members of its expert network to recommend fellowship candidates before it selected Anthropic for foundation models. According to Anthropic's case study, the team knew it was potentially missing innovators who could benefit from the foundation's support, but it did not have the time or resources to broaden its search.